It would be a mistake to assume that a file uploaded during one conversation with Claude is visible only within that conversation, or only to the end user who supplied it. Sessions don't restrict it either. Every API key that can access the workspace can access every file uploaded there, because the Files API makes uploads accessible across the whole workspace.